**Worked example: converting a plate reader export in Claude Code**

Priya is a data engineer whose lab exports plate reader results as Excel files. She wants them in Allotrope Simple Model (ASM) JSON, a standardized format for instrument data, and she wants a conversion that she can repeat in a production pipeline. She picks the Instrument Data to Allotrope skill and installs it in Claude Code.

**Step 1: install.** Priya downloads the skill's ZIP file. On her own computer she creates a new folder called `instrument-data-to-allotrope` inside `~/.claude/skills/` and unzips the download into it. She confirms that `SKILL.md` ended up here:

```
~/.claude/skills/instrument-data-to-allotrope/SKILL.md
```

**Step 2: verify.** She starts Claude Code and lists the skills:

```
/skills
```

The name `instrument-data-to-allotrope` appears, which is the check that she was after.

**Step 3: convert.** Priya asks Claude to convert one of the Excel exports to ASM JSON. Excel is among the raw formats that the skill takes, alongside CSV, TXT and others. Had she preferred a table, she could have asked for the skill's other output, a flattened 2D CSV.

**Step 4: take it to production.** The skill also generates exportable parser code in Python, intended to let data engineers replicate a conversion reliably. Priya exports that code and uses it in her pipeline to reproduce the conversion.